SEP-1319, a Model Context Protocol (MCP) proposal created on 2025-08-08, refactors the MCP specification document itself. Its principle is that the data structures used as `params` or `result` for RPC methods are defined as standalone, named schemas, which the method definitions then reference. The `tools/call` request, shown in TypeScript, ends up pointing at a named payload type:

```ts
export interface CallToolRequest extends Request {
  method: "tools/call";
  params: CallToolRequestParams;
}
```

What changes is how the specification is organized. Protocol behavior is not what SEP-1319 modifies.